A radar memo will miss the very cases it was built to catch if a product's surface differs from the default trigger keywords and nobody retunes them before the first run. The fix has four parts: remove inapplicable categories, add domain terms such as FedRAMP, PCI, HITRUST, TCPA or biometrics, adjust severity thresholds against the calibration table, and re-deploy. The defaults, which cover COPPA, HIPAA, AI vendor names and others, are opinionated by the README's own description. They sit in the `launch-watcher` system prompt used by Launch Radar in Anthropic's anthropics/claude-for-legal repository.